Seating charts at a wedding planning service are drafted by agents, and the founder wants those agents described in version-controlled files, in the company's AWS account, through Amazon Bedrock. She asks for the smallest configuration that will do the job.

The Anthropic Terraform provider manages resources for Claude Managed Agents on Amazon Bedrock once its provider block, the settings that tell Terraform where to connect, holds three required arguments. `platform` selects Bedrock, `aws_account_id` names the AWS account, and `aws_region` names the region:

```hcl
provider "anthropic" {
  platform       = "bedrock"
  aws_region     = "us-east-1"
  aws_account_id = "123456789012"
}
```

The region isn't a free choice. It must be one of the AWS regions where Claude Managed Agents is available, so she checks that list first. A fourth argument, `workspace_id`, is optional on this platform and defaults to the Amazon Bedrock project `default`.